**Questions and Answers on Client Ledgers in Meridian Connector for Xero**

*Which clients does the connector work with?*
Meridian Connector for Xero, according to its Claude plugin marketplace listing, works across a firm's authorized Xero clients. The firm connects the clients it authorizes.

*What levels of ledger access are there?*
There are two, read-only and read-write. A firm selects one for each client, so two clients of the same firm can have different settings.

*Where does the team do its work?*
Staff work from the AI tool their team uses. The listing describes delegating to Meridian Starter from Claude or Cowork.

*Which tools relate to the ledger and to assets?*
Eight of the listed tools fall in this area. For accounts and bank activity there are `create-account` and `create-bank-transaction`. Manual journals have a pair, `create-manual-journal` and `delete-manual-journal`. Fixed assets are covered by `create-fixed-asset` and `create-fixed-asset-type`, and tracking by `create-tracking-category` and `create-tracking-options`.

*What guides the work for a particular client?*
The listing points to two things: reusable checklists, which are a firm's procedures turned into repeatable steps, and client-specific context.

*Does anything carry over between runs?*
Yes. Per the listing, progress and client-specific instructions are kept available, and the team can review and reuse them the next time the work is run.

*What remains for people to do after a run?*
The team reviews the results, along with any items that call for its judgment.